Samir administers workstations for a research lab. He wants one boundary around everything in a Claude Code session, including the hooks and local MCP servers that the researchers add, and he has been trying to get there by tightening sandbox settings one at a time.

Those settings cannot cover it all. Bash sandboxing applies to the shell commands Claude runs with the Bash, PowerShell, and Monitor tools and to the programs they start. Tools such as Read, Write, and WebFetch run outside it, command hooks and local MCP servers can run with the user's own access, and excluded commands or retries outside the sandbox can run unsandboxed.

To limit the tools and commands that run outside the sandbox, Samir runs Claude Code (local mode) in a container or virtual machine with a network allowlist.